Marta maintains an internal HTTP wrapper that several teams use to call the Claude API. She is adding a method that fetches tool-generated files and has to decide which request headers her method should expose as arguments, and whether any of them must be mandatory.

For the Claude API's Download File endpoint, `GET /v1/files/{file_id}/content`, two headers are listed as parameters: `anthropic-version` and `anthropic-workspace-id`. Both are strings and both are optional, so Marta can model them as two optional string arguments.

A request to `api.anthropic.com` that sets the version looks like this:

```bash
curl https://api.anthropic.com/v1/files/$FILE_ID/content \
    -H 'anthropic-version: 2026-10-21' \
    -H "Authorization: Bearer $ANTHROPIC_API_KEY"
```

The curl example for Claude Platform on AWS also sends the second one, written as `-H "anthropic-workspace-id: $ANTHROPIC_AWS_WORKSPACE_ID"`.